**Architecture meeting minutes: a C# service on Google Cloud**

*Agenda:* whether the new order-lookup service should use Claude through the Messages API or through Managed Agents, given that it is written in C# and hosted on Google Cloud.

*Item 1: language.* The C# SDK includes the tool runner, a beta helper created with `client.Beta.Messages.ToolRunner` that executes our tools and handles the request/response cycle. One attendee assumed that the Managed Agents counterpart, the session tool runner, would come with it. The group checked: the SDKs named for the session tool runner are Python, TypeScript and Go. C# is absent from that list, as are Java, PHP and Ruby, though all four have the regular tool runner.

*Item 2: platform.* Both Google options were reviewed. Claude Models on Google Cloud (Anthropic managed) and Claude Models on Google Cloud (Google managed) each list the tool runner for the Messages API alone, in beta, for all models. Neither has a Managed Agents entry. The same holds for Microsoft Foundry, Amazon Bedrock and Amazon Bedrock (bedrock-runtime), which brings the count of Messages-only platforms to five.

*Item 3: a possible future move.* Asked which API keeps tool runner support wherever we host, the group noted that only the Messages API has it on all seven listed platforms. The seven are the five above plus the Claude API and Claude Platform on AWS. That support spans all models and is beta throughout.

*Decision:* build on the Messages API with the C# tool runner. Reopen the Managed Agents question only alongside a change of both SDK language and platform.